A marketing agency has finished a campaign, and Farid is told to remove Claude from the campaign's Slack channel. Terraform refuses when he tries to destroy the resource.

The refusal is a default of the Anthropic Terraform provider (public beta). On `anthropic_beta_claude_tag_slack_channel`, the `deletion_protection` argument defaults to `true`, which makes Terraform refuse to destroy or replace the resource. Destroying has a cost: it removes the channel from Claude Tag, along with the sessions and memory it had.

Farid has to apply a change first. He sets `deletion_protection = false`, and because Claude is on in the channel he sets `enabled = false` too. The IDs here are samples:

```terraform
resource "anthropic_beta_claude_tag_slack_channel" "example_beta_claude_tag_slack_channel" {
  slack = {
    channel_id   = "C0456EFGH"
    workspace_id = "T0123ABCD"
  }
  settings = {
    enabled = false
  }
  deletion_protection = false
}
```

Once that apply succeeds, he can destroy or replace the resource.